**Q: If we run the Claude Science app on our own Linux box where the datasets sit, does everything stay local, model included?**

Not everything. Running Claude Science next to your data, on a Linux server or virtual machine you control, keeps the datasets on your infrastructure, with two limits.

First, whatever Claude reads into the conversation still leaves the machine. Requests to Claude carry the conversation so far, including the contents of files Claude has read and any code or command output. Second, the model doesn't run on your server: Claude's inference still runs on Anthropic's service.

This setup belongs to the standalone Claude Science app, whose access ended on December 16, 2026 (January 8, 2027 for Enterprise).